**Nested data in three SQL dialects**

A column may hold a JSON document, an array or a record with named fields, and each warehouse has its own notation for reaching inside. The sql-queries skill of Anthropic's Data Analyst plugin (in anthropics/knowledge-work-plugins) sets out the notation for PostgreSQL, Snowflake and BigQuery.

PostgreSQL uses arrow operators, and the operator decides the type returned:

```sql
data->>'key'  -- text
data->'nested'->'key'  -- json
data#>>'{path,to,key}'  -- nested text
```

Its array operations are `ARRAY_AGG(column)`, `ANY(array_column)` and `array_column @> ARRAY['value']`. For plain strings, it joins with `||` or `CONCAT()` and splits with `SPLIT_PART(str, delimiter, position)`.

Snowflake keeps semi-structured values in the VARIANT type. A single colon steps along a path and a double colon casts the result, so `data:customer:name::STRING` yields a string and `data:items[0]:price::NUMBER` yields a number. `PARSE_JSON` and `GET_PATH(variant_col, 'path.to.key')` are the related functions. To give each element of a nested array its own row, a query adds `LATERAL FLATTEN(input => t.data:items) item` and then reads fields such as `item.value:name::STRING`.

BigQuery's entry deals with arrays and structs. A struct field is read with a dot, as `struct_column.field_name`. Arrays are handled with `ARRAY_AGG`, `UNNEST(array_column)` and `ARRAY_LENGTH`, and membership is tested with `value IN UNNEST(array_column)`. Two functions convert between strings and arrays: `SPLIT(str, delimiter)` returns an ARRAY, and `ARRAY_TO_STRING(array, delimiter)` joins an array into one string.